**Quick sanity check for a diagram I'm making: with self-hosted sandboxes in Claude Managed Agents, which boxes go on our side and which on Anthropic's?**

Put only the sandboxes on your side. Self-hosted sandboxes run the agent's tool calls on your infrastructure, and Claude still runs on Anthropic's side.

Check that this is the option your team chose, because the similarly named Self-hosted Claude Managed Agents gives a different diagram. That option puts the whole Managed Agents service on your infrastructure, so four boxes are yours: the API, the agent loop, the storage and the sandboxes. The difference between the two is scope. One moves tool execution to you, and the other makes you the host of the entire service.